**Q: Child welfare data is about as sensitive as it gets. How did Binti pick an AI vendor, and why did it land on Claude?**

Binti, a child welfare technology company, required HIPAA compliance, SOC 2 certification and guarantees against training on client data. According to Anthropic's case study, Binti evaluated multiple AI models with mock family interviews and chose Claude because, in that evaluation, it excelled at both security and appropriate boundaries; the case study does not name the Claude version tested. Felicia Curcuru, Binti's co-founder and CEO, said: "Anthropic prioritizes security and trust above everything else. They don't train on our data and made HIPAA compliance straightforward."